The core Zoom group scopes are `group:write:group`, `group:read:group`, `group:read:list_groups`, `group:update:group` and `group:delete:group`. They cover creating, getting, listing, updating and deleting groups, in that order. In the granular OAuth scopes reference of the partner-built Zoom plugin for Claude (anthropics/knowledge-work-plugins), each one carries an `:admin` or `:master` suffix, so "Create a group" appears as `group:write:group:admin` and `group:write:group:master`.